**Comparison: setup and tooling in the quote-build cost buildup**

Setup and tooling are separate lines in the buildup produced by the quote-build skill of Anthropic's Claude for Manufacturing plugin, and the skill gives each its own rules. To amortize a cost here means to spread it across the quantity.

| | Setup | Tooling |
|---|---|---|
| What it is | The one-time cost of preparing a machine for the job | Fixtures or dies |
| Treatment | Amortized across the quantity | Often charged separately as NRE (non-recurring engineering) rather than amortized |
| What is shown | The total and the per-unit contribution at each quantity | Which treatment applies, and who owns the tooling at the end |

The skill calls setup the single most important line for understanding a make-to-order quote. It is the reason unit price drops sharply with volume and the reason quantity breaks exist at all. The total and the per-unit share, read together, explain the entire shape of the price curve to a customer who asks about it.

That arithmetic needs setup to be known apart from run time, so the skill carries setup and run separately at every rung of its hours ladder, the ranked list of places where hours can come from. A lumped total has an unknown split, which is stated openly, and the total is never re-amortized over another quantity. Break calculations use the highest rung that has a split, while the lumped figure is displayed alongside at its original quantity.

For tooling the concern is different. Amortizing it or charging it separately "changes the comparison entirely", which is why the treatment must be stated.